**A server error doesn't prove that the refresh failed**

`auth.claude.com` can replace a customer's refresh token and still answer with a `5xx`. For Linked billing (Claude Platform OAuth, in beta), Anthropic's Python sample therefore treats such answers like a connection that dropped after sending: it repeats the identical request once, right away, if no more than 4 seconds have passed. Only a `503` with both marks of a refusal is exempt. The check lives in `is_lost()`:

```python
if response.status_code < 500:
    return False
refused = (
    response.status_code == 503
    and error_body(response).get("type") == "error"
    and "retry-after" in response.headers
)
return not refused
```